Support tickets for an events company's Windows app keep saying the same thing: "The AI questions feature didn't start, and I don't know whether anyone even saw my request." Noah wants the failure message to say more.

For AI Query, the AI Companion feature that answers questions about meeting content, the Zoom Meeting SDK for Windows fires `onFailedToStartQuery(bool bTimeout)` when starting fails. The single flag separates two outcomes, according to the AI Companion example in the partner-built Zoom plugin. A `bTimeout` of true means the request timed out, and false means the request was declined.

```cpp
void onFailedToStartQuery(bool bTimeout) override {
    if (bTimeout) {
        // Request timed out
    } else {
        // Request declined
    }
}
```

Noah overrides this callback in his `IMeetingAICompanionQueryHelperEvent` subclass and writes a separate message for each branch.